Before a Model Context Protocol (MCP) proposal moves forward, someone has to confirm that it meets quality standards, offer constructive feedback on its text and ask for changes that reflect what the community has said. The role is held by a Core Maintainer or a Maintainer, who champions the SEP during review. SEP-1850, accepted on 2025-11-28 as MCP's PR-Based SEP Workflow, calls this person the Sponsor.